**What should a reviewer look at to sign off on a workspace copy? A colleague made it with `tar` from a session on our self-hosted Claude Managed Agents server.**

Ask for two things. The first is the output of the copy itself, which must contain no error. The second is a listing of the archive, which must show the files you expect from that session's `/workspace`. If the archive is named `workspace.tar`, the listing comes from:

```bash
tar -tf workspace.tar
```

Both checks are needed, and one doesn't replace the other. Finish them before anyone archives the session, because archiving can't be undone and an archived session can lose its volume at any time. To inspect the contents, unpack the archive in an empty folder.